A document can carry the label "NDA" while containing substantive commercial terms, which means it is not really a non-disclosure agreement. Such a document should be flagged RED right away, and a full contract review should be recommended instead. RED is the most serious of three classifications, alongside GREEN and YELLOW, and it means the document should not be signed. Claude gets this instruction from the `triage-nda` skill, which is part of the Legal plugin in Anthropic's knowledge-work-plugins repository.